A freelance web designer uses Claude Code through his Claude Max account and wants a plain list of the circumstances in which his sessions could be used to train models. For consumer products such as Claude Free, Pro and Max, including Claude Code used from those accounts, Anthropic names three cases in which it will use chats and coding sessions, including to improve its models. The first is that he chooses to allow Anthropic to use them to improve Claude. The second is that a conversation is flagged for safety review. The third is some other explicit opt-in to training, such as joining the Trusted Tester Program. Commercial products like Claude for Work and the Anthropic API are covered by a different Privacy Center article, so the list describes his Max account specifically.